`summary` is an optional top-level object in the hillclimb v2 `state.json`, the adapter-to-renderer file for Claude Platform eval reports. All six of its fields are optional too:

```ts
summary?: {
  narrative?:   string,
  best_variant?: string,
  headline_metric?: string,
  test?:  SplitScore,
  val?:   SplitScore,
  train?: SplitScore,
},
```

`narrative` holds markdown, `best_variant` holds a variant id and `headline_metric` holds a metric id. The remaining three are split scores of type `SplitScore`.